**Twenty-four tools for process data**

Twenty-four tools appear in the list, and 15 of their names begin with `list`. Three more begin with `get`, while `assign`, `create` and `delete` each start two names. Between them the tools span workflows, workflow runs, tasks, data sets, form fields, approvals and users. This is the tool set shown for the Process Street integration on the Claude marketplace, running alphabetically from `assignTask` to `listWorkflows`.